An engineer tries to group traces from a meeting-room booking helper by user, but the user column is blank in everything that the Claude API delivers. Spans sent from the application itself look normal. His organization happens to have a data-handling restriction with Anthropic.

That restriction explains the gap. For an organization with a HIPAA or FERPA restriction, Claude API OpenTelemetry destinations export metadata only, and switching a destination's content mode to Full content doesn't bring prompts or responses back. Those destinations also omit three items:

- `user.id`
- the `custom_id` of batch requests
- refusal categories

The restriction doesn't reach spans (steps in a trace) emitted by the Anthropic SDK. Each SDK client has its own content mode, `metadata_only` by default or `content`. Destination dashboards should therefore not depend on the omitted fields.